Spending is under review at a small firm whose Java tool drafts landscaping proposals. The lead developer wants a way to trade cost against answer quality per job without rewriting prompts: modest for a hedge trim, generous for a full garden redesign.

The Claude API offers this cost-quality control through two settings used together. Adaptive thinking, the recommended mode for Claude 4.6+ models, lets Claude decide when and how much to think. Effort is a level from `LOW` to `MAX` carried in `OutputConfig`. In the Java SDK both calls go on the same builder:

```java
MessageCreateParams params = MessageCreateParams.builder()
    .model("claude-opus-5-6")
    .maxTokens(16000L)
    .thinking(ThinkingConfigAdaptive.builder().build())
    .outputConfig(OutputConfig.builder()
        .effort(OutputConfig.Effort.HIGH)
        .build())
    .addUserMessage("Draft a redesign proposal for a sloped garden.")
    .build();
```

For the hedge trim, the tool swaps `HIGH` for `LOW` or `MEDIUM` and leaves the thinking line alone.